## Code review: shutdown handling in a Python `EnvironmentWorker` entrypoint

The change under review is a per-session container entrypoint for a self-hosted Claude Managed Agents environment whose sessions attach memory stores. Its first draft awaited `handle_item()` directly and the deployment killed containers to stop them.

**Blocking: no signal handling.** `EnvironmentWorker` installs no signal handlers of its own. In the Python SDK, SIGTERM and SIGINT have to cancel the task that runs `run()` or `handle_item()`. The equivalents are aborting the `signal` in TypeScript and cancelling the context in Go. Suggested version:

```python
import asyncio, contextlib, signal
from anthropic import AsyncAnthropic
from anthropic.lib.environments import EnvironmentWorker


async def main() -> None:
    async with AsyncAnthropic() as client:
        task = asyncio.create_task(EnvironmentWorker(client, workdir="/workspace").handle_item())
        loop = asyncio.get_running_loop()
        for signum in (signal.SIGINT, signal.SIGTERM):
            loop.add_signal_handler(signum, task.cancel)
        with contextlib.suppress(asyncio.CancelledError):
            await task


asyncio.run(main())
```

**Why it matters.** A worker cancelled mid-session skips the final sync, yet it still uploads changed files and removes the store directories. A killed worker does no teardown, so memory edits that were never synced disappear.

**Blocking: stop procedure.** Send SIGTERM first and leave at least 30 seconds before a hard kill.

**Approved: the empty `handle_item()` call.** It services one already-claimed work item, taking the session, work and environment IDs from the `ANTHROPIC_*` environment variables and the per-session secret from `ANTHROPIC_WORK_SECRET`. Passing `work_secret=` is the explicit alternative. The client needs no credential because the worker runs on that secret alone, which requires Python SDK 1.5.0 or later.